**Three ways a plugin command name goes wrong**

A slash command name in a Claude Code plugin can clash with a common name, be too generic, or fail to describe what it does. The plugin-dev plugin's command-development reference gives one example of each to avoid: `/test` for the clash, `/run` for being generic, and `/do-stuff` for saying nothing descriptive. Its counterexamples fix these problems through a plugin-specific prefix in `/mylyn-sync`, a descriptive action in `/analyze-performance`, and a clear purpose in `/docker-compose-up`.